Someone who has only ever used simple API keys is moving a vinyl-record recommendation service to Claude Platform on AWS, and two questions stall the work. How does AWS weigh several attached policies against each other? And where is the recording of activity configured? Access control on Claude Platform on AWS is AWS IAM, with every API route mapped to an action in the `aws-external-anthropic` namespace, so the general rules are found in AWS's own guides. Policy syntax and evaluation logic are covered by the AWS IAM User Guide at `https://docs.aws.amazon.com/IAM/latest/UserGuide/introduction.html`, which answers the first question. The second belongs to the AWS CloudTrail User Guide at `https://docs.aws.amazon.com/awscloudtrail/latest/userguide/`, the reference for audit logging configuration.